The EU AI Act transparency obligations are tracked under "AI transparency and synthetic content" in the Product Legal Currency Watch, a reference file in the claude-for-legal product-legal plugin. As of May 2026, the file reports that these obligations are on a shortened timeline: the Digital Omnibus set the grace period to 3 months, and the deadline is December 2, 2026.